The Strand AI connector for Claude, which predicts spatial proteomics from H&E histology slides, uses OAuth for its connections. OAuth binds each connection to a single Strand AI user and a single organization, so any given connection between Claude and Strand AI has one user and one organization attached to it.